**Q: My understanding is that a paused deployment in the Anthropic Terraform provider has a separate "not found" error for skills, distinct from the one for files. Correct?**

A: Correct. In the `anthropic_beta_deployment` data source, the attribute `paused_reason.error.error` holds the failed run's error for a paused Claude Managed Agents deployment, and `skill_not_found_error` and `file_not_found_error` are separate variants of it. There are five "not found" variants in total: `environment_not_found_error`, `file_not_found_error`, `session_resource_not_found_error`, `skill_not_found_error` and `vault_not_found_error`. Those five belong to a set of 14 read-only error variants under the same attribute.